A school librarian has a letter from her doctor in cramped handwriting. She worries that a text version of it could get a drug name or a date wrong, and she wants a way to check and fix it. She also expects new results every few months.

Health Data Avatar (HDA), a plugin listed in the Claude marketplace, covers both needs. A transcription is the text version of a medical file, and the HDA listing says that users can review and edit transcriptions anytime and compare them with the originals. She can read the transcription against the doctor's letter and correct any word that differs. For the later results, the listing says that users can continuously enrich their health history "so nothing gets lost", which lets her record grow as new documents arrive.